Testing in the Simulator rules out App Attest, Apple's service for proving an app is genuine, because it needs a physical device. A Swift app using the beta Claude for Foundation Models package (OS 27 betas) can instead authenticate during development with a Developer API key scoped to a single workspace, through the `.apiKey` mode:

```swift
let model = ClaudeLanguageModel(name: .sonnet5, auth: .apiKey("YOUR_API_KEY"))
```

Never ship this configuration. Anyone could pull the key out of the app and run requests at your account's expense, so replace it with App Attest or a proxy first.